Two colleagues at a biotech startup compare frustrations over coffee. One sees no movement at all in her cell-fate analysis. The other sees clear movement, except that mature cells appear to turn back into progenitors.

Both ran veloVI, a deep learning method for RNA velocity, and both problems appear in the troubleshooting table of the veloVI reference in the scvi-tools skill of Anthropic's bio-research plugin. The table attributes "No velocity signal" to low unspliced counts, meaning too few reads from newly transcribed, intron-containing RNA. Its fix is to check sequencing depth and use kb-python, the kallisto|bustools route that the document offers as a faster alternative to velocyto for generating spliced and unspliced counts. For "Reversed direction", the listed cause is wrong root assignment, and the listed fix is to set the root cells manually.